A tooling engineer wants vulnerability findings to show up in GitHub and in a weekly script. The script should flag only problems the team hasn't seen before.

Alongside its human-readable report, the Claude Security plugin for Claude Code writes the same findings in two machine-readable files. `CLAUDE-SECURITY-RESULTS.jsonl` holds one JSON object per line, which suits her script. `CLAUDE-SECURITY-RESULTS.sarif` is a SARIF 2.1.0 log for GitHub code scanning, IDE SARIF viewers and other tooling that speaks the standard.

Each JSONL record carries a `claudeSecurityPluginFindingId`, and the SARIF log carries the same id. It is designed to stay the same from scan to scan so that tooling can tell a known finding from a new one. Her script can compare this week's ids with last week's.